`pending_creates` is an application-defined dict in a Python Agent SDK todo tracker that holds new tasks until their IDs are known. `TaskCreate`, the tool that adds a todo in sessions with the task-tracking tools, doesn't carry the assigned task ID in its input. The tracker therefore saves the call's `subject` and its in-progress label `activeForm` under the `ToolUseBlock`'s `block.id`, then pops that entry by `block.tool_use_id` once the matching `ToolResultBlock` arrives.

```python
# On the ToolUseBlock
if block.name == "TaskCreate":
    self.pending_creates[block.id] = {
        "subject": block.input.get("subject", ""),
        "activeForm": block.input.get("activeForm") or block.input.get("active_form"),
    }

# On the ToolResultBlock
create = self.pending_creates.pop(block.tool_use_id, None)
```